An architecture firm with a Claude Enterprise organization has an internal adoption report that called `/v1/organizations/usage_report/messages` and `/v1/organizations/cost_report` with an Analytics API key. The developer ports it, then sees larger totals and an empty per-workspace table.

Those two legacy endpoints are not available to Claude Enterprise organizations. The replacement is the Usage and Cost Analytics API (in beta), called with a key that has the `read:analytics` scope. Two differences explain the symptoms.

First, for Claude Enterprise organizations it returns `null` for `workspace_id` and `api_key_id`, so tables keyed on those fields have nothing to show, and there is no default workspace ID to map.

Second, usage totals can be higher. The legacy usage report left out some Claude products, such as Cowork, text chats in Claude, and Claude Code in the terminal. The Analytics API counts that usage.